**Does Checkmarx Remediation Assist just flag problems and leave developers to write the patch?**

No, it goes further than flagging. Remediation Assist, the Claude-powered fix agent in the Checkmarx application security platform, starts from a vulnerability that has been prioritized and turns it into a fix that is ready for review. Checkmarx's Claude Marketplace listing gives the benefit as developers spending less time writing patches from scratch. Ranking findings by risk is the job of a different Checkmarx agent, Triage Assist, while Remediation Assist produces the fix itself.